# Troubleshooting: an Update Deployment request adapted for Google Cloud (Anthropic managed)

**Situation.** A curl command that updates a Claude Managed Agents deployment (an agent bound to its environment, credentials, initial events and optional schedule) was copied from another platform and is not working against Google Cloud (Anthropic managed). Compare it with this reference request for the beta Update Deployment endpoint:

```bash
curl https://claude.googleapis.com/v1/projects/$ANTHROPIC_GOOGLE_CLOUD_PROJECT/locations/global/workspaces/$ANTHROPIC_GOOGLE_CLOUD_WORKSPACE_ID/invoke/v1/deployments/$DEPLOYMENT_ID \
    -H 'Content-Type: application/json' \
    -H 'anthropic-version: 2026-10-21' \
    -H 'anthropic-beta: managed-agents-2026-04-01' \
    -H "Authorization: Bearer $(gcloud auth application-default print-access-token)" \
    -d '{"schedule": {"expression": "0 9 * * 1-5", "timezone": "America/Los_Angeles", "type": "cron"}}'
```

**Check what follows `Bearer`.** A command taken from the direct Claude API has an `Authorization: Bearer` header too, so it looks correct at a glance, but it carries `$ANTHROPIC_API_KEY`. The Google Cloud request carries a Google access token from application default credentials, printed by `gcloud auth application-default print-access-token`.

**Check where the workspace ID sits.** A command taken from Claude Platform on AWS has the workspace in an `anthropic-workspace-id` header. In the Google Cloud request it is part of the URL path, as `workspaces/$ANTHROPIC_GOOGLE_CLOUD_WORKSPACE_ID`.

**Check that the shared headers survived the edit.** The example requests for Google Cloud and for AWS both send `Content-Type: application/json`, `anthropic-version: 2026-10-21` and `anthropic-beta: managed-agents-2026-04-01`. None of these values changes with the platform, so any difference was introduced during copying.

**Check for AWS leftovers.** The options `--aws-sigv4` and `--user`, and the `x-amz-security-token` header, come from the AWS form of the call and have no place in the Google Cloud request above.